Teammates cannot see a newly published project status page until its owner shares it, and sharing is done from the claude.ai viewer. Before that step, the page at `claude.ai/code/artifact/...` is private to the user. It gets to that address by way of Claude Code's built-in `Artifact` tool, which is the publishing mechanism used by Anthropic's project-artifact plugin.